The S&P Global Plugin's skills can be used in Microsoft Copilot, according to the plugin's README. The user pastes the skill content into a custom prompt or a system instruction, depending on the Copilot configuration (M365 Copilot, Copilot Studio, etc.). Enterprise deployments via Copilot Studio also allow knowledge sources to be uploaded directly.